**Which model does a Claude Code GitHub Actions run use?**

Two things decide the model when a workflow doesn't name one: your account type, and the version of Claude Code installed by the `anthropics/claude-code-action` step. Because the action may install a version that predates the newest release, the default follows that older version in such cases. To choose the model yourself, for example `claude-sonnet-5`, add the `--model` argument to `claude_args`, the input that holds CLI arguments.

```yaml
- uses: anthropics/claude-code-action@v1
  with:
    claude_args: "--model claude-sonnet-5"
```